**What kinds of work can the SAP HANA CLI plugin for Claude Code actually do? Just the broad areas, please.**

The plugin groups its key capabilities into eight categories: schema exploration, object inspection, data tools, performance monitoring, security, backup & recovery, system administration, and developer tools. Between them they hold the 150+ SAP HANA database tools that the SAP HANA CLI plugin connects to Claude Code over the Model Context Protocol (MCP). The range covers both administration and development, from looking up which tables exist to checking system health or generating CDS definitions. The plugin supports SAP HANA Cloud as well as on-premise databases.